Some edits that an application makes to its Messages API conversation history invalidate `thinking` blocks. To locate such edits, measure them and then repair them, a developer can have Claude carry out a preserved thinking migration. The `claude-api` skill, an open-source Agent Skill that comes with Claude Code, exposes this work through a dedicated subcommand:

```text
/claude-api preserved-thinking-migration
```